**How long after approval should our onboarding flow wait before a customer's Enterprise Frontier Safeguards features are usable?**

Usually seconds, sometimes a few minutes. For a customer that your platform marked for Enterprise Frontier Safeguards (EFS), all four features (`data_retention_exemption`, `cmek`, `storage`, and `human_review_exemption`) usually turn `active` within seconds of Anthropic's approval, though it can take a few minutes.

Because the delay varies, a short fixed sleep can end too early. Have the onboarding flow retrieve the customer's user profile with `GET /v1/user_profiles/{id}` and read each `status` under `programs.efs.features`. A feature that isn't `active` right after approval may still be inside that window, so retrieve the profile again before treating it as a problem.